**`APIException` does not cover dropped streams in PHP**

`APIException`, the widest error class in the Claude API PHP SDK, stops short of a connection lost in mid-stream. With Guzzle 7 as the HTTP client, a connection reset during the stream raises PHP's own `\RuntimeException`, which needs a clause of its own:

```php
try {
    // read the Claude API stream
} catch (\Anthropic\Core\Exceptions\APIException $e) {
    // SDK errors
} catch (\RuntimeException $e) {
    // connection reset with Guzzle 7
}
```

Neither clause fires if the server closes the connection in mid-stream, since the stream then ends without an error. Look for the `message_stop` event to catch that case.